Existing Model Context Protocol (MCP) authorization flows were left unchanged when the OAuth client credentials flow was proposed for machine-to-machine use. The change only added a new flow next to the ones already defined, which made it fully backward compatible. That additive change is SEP-1046, "Support OAuth client credentials flow in authorization", dated 2025-07-23. Now Final, it is kept as a historical record and leaves out any protocol changes made after finalization, which the current MCP specification tracks.